A retail analytics team uploads a sales spreadsheet to several claude.ai chats so that Claude can run code against it. The spreadsheet turns out to be the wrong quarter's draft, and the developer who administers their Claude Enterprise organization writes a one-line fix that deletes the file by ID.

That fix is incomplete. When a file is uploaded to a chat with code execution on, the chat keeps its own copy for running code, and the Compliance API's Delete file endpoint leaves that copy untouched.

To remove it, the developer must delete each chat that uses the file, calling `DELETE /v1/compliance/apps/chats/{claude_chat_id}` once per chat with a Compliance Access Key that holds `delete:compliance_user_data`. Delete chat also removes the chat's messages and any files attached to them, and nothing can be restored afterward, so anything worth keeping should be fetched beforehand with Get chat messages.